Daniel is adding two send buttons to a software vendor's embedded Zoom webinar: one lets a prospect quietly ask the presenters about cost, and the other greets the whole audience. He needs to know which call goes behind each.

The Zoom plugin's Meeting SDK webinars reference, part of anthropics/knowledge-work-plugins, shows two methods on the chat client. An attendee writes to all panelists, the presenter-level role in a webinar, with `chatClient.send(...)`. A message to everyone uses `chatClient.sendToAll(...)`, but only if that is allowed, since chat permissions differ in webinars.

```javascript
const chatClient = client.getChatClient();

// Send to panelists (attendee)
await chatClient.send('Question about pricing', /* to all panelists */);

// Send to everyone (if allowed)
await chatClient.sendToAll('Hello everyone!');
```

Daniel wires his first button to `send` and his second to `sendToAll`, remembering that the second depends on the webinar permitting messages to everyone.